The **Add managers** list on a Claude Tag channel's page accepts both people and groups, and treats them differently. People who are added join the channel's default group. A group that's picked comes from `claude.ai/admin-settings/groups`, and one group can manage several Slack channels. Adding a group leaves every member's access level as it was, which matters because the channel manager role works only on the **Custom roles** level. Channel managers are available on the Enterprise plan.